Porting a Claude Messages API call from one language to another means changing both the method name and the way arguments are passed. TypeScript and C# await the call in the Claude API quickstart, as `await client.messages.create({...})` and `await client.Messages.Create(new MessageCreateParams {...})`. Python writes `client.messages.create(...)` with no `await`. The Anthropic Go SDK differs most, since its first argument is a context and its method ends in `New`: `client.Messages.New(context.Background(), anthropic.MessageNewParams{...})`.